sec-default's check on mods that run the model's call early in Claude Code limits what a failure affects: a failure refuses only what matched a remembered call. When nothing matches, no policy is read, except for a write where managed settings list a mod. A write counts as matched where sec-default's own look at where a path leads tells nothing, unless the folder's list shows no link of that name, wherever such looks are held.